If a cheaper model asks the stronger one for help on nearly every task, running the stronger model directly costs less. Anthropic saw this on Chartography, a chart-reading benchmark: Claude Fable 5.1 alone at `medium` effort scored 67.5, while Claude Opus 5 at low effort, calling Fable 5.1 on 88% of tasks, scored 63.0 and 67.0 (mean 65.0) for $0.47 USD a chart, roughly 1.8 times the solo cost. That second arrangement, an executor paired with an advisor, ran on Claude Managed Agents.